Where WebFetch/WebSearch aren't available in a deployment of Claude Desktop on 3P (third-party mode), an administrator can turn off Claude Code's bundled skills and workflows, meaning deep-research and similar ones. A single boolean in the managed configuration handles this, and the app has supported it since version 1.15962.0. Its name is `disableBundledSkills`.